# Where a file is recorded depends on who supplied it

Evals built with the claude-api skill store each case in two places. A row in `results.jsonl` describes the case and its result, and a trace file (`traces/<id>_rep<k>.json`) holds the conversation turn by turn. Both can carry an `attachments` array, and the direction of the file decides which one gets it. A file handed to the app belongs to the case, so it is listed on the row. A file the model produced belongs to one moment in the conversation, so it is listed on the turn that created it.

Take a case in which the app reads a PDF and answers with a web page. The row carries the input:

```json
"attachments": [{"kind":"pdf","ref":"baseline/inputs/case_3.pdf","alt":"source doc"}]
```

Here `kind` names the file type, `ref` locates the file, and `alt` adds a description. The skill's full viewer places an input like this above the first user turn.

For the output, the runner first writes the file beneath the variant directory (`baseline` here, or `v<N>` for a later variant) and then points the assistant turn at it:

```json
{"role":"assistant","content":"...","attachments":[{"kind":"html","ref":"baseline/out/case_3.html"}]}
```

Both `ref` values begin at the flow root, the `.claude/hillclimb/<flow>/` directory that the report builders read. That convention holds even when nothing gets rendered. The lite builder, `build-report-lite.mjs`, draws no artifacts at all; it supplies a link to each trace file, and the reader opens the `ref` paths by hand. Keeping paths relative to the flow root serves that reader and the full viewer equally.